An engineering lead describes a plan to reuse existing customer records for a new purpose, and the privacy check comes back telling the team to halt. He wonders whether filling out an assessment would clear the way. Under the use-case-triage skill in the privacy-legal plugin, part of Anthropic's anthropics/claude-for-legal repository, the STOP classification means something different from a request for an assessment. It means the processing activity conflicts with the privacy policy, or has no lawful basis as described. The skill says the activity needs redesign before proceeding. The judgment applies to the activity in the form he described it, so his next task is to change the design. The output of `/privacy-legal:use-case-triage` includes the reasoning behind the label, and a lawyer reviews the draft and decides.